**`addListener` and `removeListener` (Zoom Video SDK for Linux)**

`addListener` and `removeListener` are methods of `IZoomVideoSDK`, the main interface of the Zoom Video SDK for Linux. The first registers event callbacks and the second removes them. Each takes a single argument, an `IZoomVideoSDKDelegate*` named `listener`, and returns `void`. `IZoomVideoSDKDelegate` is the SDK class that holds the event callbacks for session events.

```cpp
// Listeners
virtual void addListener(IZoomVideoSDKDelegate* listener) = 0;
virtual void removeListener(IZoomVideoSDKDelegate* listener) = 0;
```